Shell integration, a VS Code terminal feature, is how Claude looks up your terminal commands from the chat panel of the Claude Code VS Code extension. It isn't available in Command Prompt, or in Windows PowerShell under its default execution policy, so the lookup doesn't work in those terminals. For any terminal without shell integration, include the output with `@terminal`.